**Q: I inherited a shared analysis environment and have no idea how old its scvi-tools is. I heard you can just test whether the SCVI class has `setup_anndata` to tell which API you're on. Does that hold up?**

It does, and it is the check that the scvi-tools environment reference in Anthropic's Bio-Research plugin uses. If `hasattr(scvi.model.SCVI, 'setup_anndata')` is true, the environment has the current 1.x API. If it is false, the deprecated 0.x API is in use and scvi-tools should be upgraded, for example with `pip install --upgrade scvi-tools`.

```python
import scvi

# Check if using 1.x API
if hasattr(scvi.model.SCVI, 'setup_anndata'):
    print("Using scvi-tools 1.x API")
else:
    print("WARNING: Using deprecated 0.x API - please upgrade")
```